**Can the Cirra AI Salesforce Admin plugin draw out a data model or an OAuth flow, and in what format?**

Both are covered by the sf-diagram skill. Its Claude marketplace description says it creates Salesforce architecture diagrams using Mermaid, with ASCII as a fallback. The listing suggests using sf-diagram to visualize OAuth flows, data models (ERDs), integration sequences, system landscapes and role hierarchies, among other subjects. An architect documenting an org with Cirra AI Salesforce Admin could ask it for an ERD of the data model, a sequence for an integration, or a view of the role hierarchy.